**Q: Do I need to recreate the Claude sign-in button from a screenshot, or is there markup somewhere?**

There's markup, so you don't need to rebuild it by eye. The Claude buttons documentation has the HTML and CSS for the button, and you copy it from there into the pages your MCP connector's authorization server shows. You'll find the button colors and the Claude logo file in the same place.

Pick the light or the dark version, then put it on your login page, where a Claude button is required for connectors that offer signing in with Claude. The feature is in beta, so details can change.